Reviewing a colleague's script, Amara, a backend developer at an online tutoring company, noticed that a workspace identifier appears in two places in a request for a workspace's usage caps. She was about to delete the header as a duplicate of the URL.

The Claude Platform on AWS form of the List Workspace Rate Limits request includes both, under separate variable names. `$WORKSPACE_ID` fills the `workspace_id` path parameter, which names the workspace whose rate limits are listed. In addition, the request sends an `anthropic-workspace-id` header holding `$ANTHROPIC_AWS_WORKSPACE_ID`:

```bash
curl https://aws-external-anthropic.$AWS_REGION.api.aws/v1/organizations/workspaces/$WORKSPACE_ID/rate_limits \
    -H 'anthropic-version: 2026-10-21' \
    --aws-sigv4 "aws:amz:$AWS_REGION:aws-external-anthropic" \
    --user "$AWS_ACCESS_KEY_ID:$AWS_SECRET_ACCESS_KEY" \
    -H "x-amz-security-token: $AWS_SESSION_TOKEN" \
    -H "anthropic-workspace-id: $ANTHROPIC_AWS_WORKSPACE_ID"
```

Amara keeps the header so the script matches Anthropic's AWS request pattern, and makes sure both environment variables are set before it runs.